Before handing her booking page's checks to an AI, QA lead Fatima wants to know what will happen during a run. Her worry is leftover text from one test spoiling the next, and a result she cannot act on.

Claude's computer use feature, which lets Claude control a desktop environment directly, follows a structured approach when given a testing task. Claude:

- opens a browser and navigates to the application
- executes each test case step by step
- takes screenshots to verify visual behavior
- refreshes the page between tests to ensure a clean state
- documents results with specific details about what passed or failed
- provides a summary report with actionable findings

The page refresh answers her first concern, and the summary report answers the second. Fatima should still run the session in isolation and verify important results manually.